**Q: I'm new to prompting Claude and my results are hit or miss. What should I change first?**

Make the prompt more specific. Stating exactly what you want is one of the most effective ways to improve Claude's results. A short, open request leaves every decision to the model's interpretation, and its choices may not match what you had in mind. A specific prompt directs Claude toward the output you are looking for by adding either clear guidelines or steps. Guidelines describe the output, as in "keep under 1,000 words". Steps tell Claude how to proceed, as in "brainstorm 3 talents that would create dramatic tension, then pick the most interesting talent". Both reduce how much of the result depends on the model's own reading of your request.